The `agent` field on a dynamic workflow run's thread in Claude Managed Agents (beta) takes two forms. For an agent listed in `workflows.predefined_agents`, it is that agent's snapshot, the same as on a roster agent's thread, so only `workflow_run_id` distinguishes the thread from a delegated one. For an inline agent, meaning one the workflow defines itself, `agent` has `type: "inline"` and shows the `name`, `description` and `system` that the workflow gave it. An inline `agent` has no `id`, `version` or `multiagent`.